**Q: Since a Claude agent can handle almost anything, I assume it's simply better than a fixed workflow and I should build everything as an agent. Any downside?**

There is one. Agents built with the Claude API are attractive for applications that face varied, unpredictable tasks: you create the agent once, confirm that it works reasonably well, and deploy it against a wide range of problems. That flexibility comes with trade-offs in reliability and cost. Getting tasks completed reliably and economically is often harder with an agent, where Claude receives a goal and tools and plans its own steps.

When you know the exact steps a task needs, a structured workflow is the better fit. Choose an agent when the steps can't be predicted and the trade-offs are acceptable to you.